**If I point a service account key at the Claude Admin API, does it get full admin rights automatically? I'm trying to work out what it could touch.**

It gets no automatic upgrade. A service account key has the permissions of the account it is linked to, and a personal key works the same way. To know what the key can do, look at what that account is allowed to do.

For the Admin API to accept it, the key must be scoped to the organization. Pass it in the `x-api-key` header or the `authorization: Bearer` header. Certain calls are closed to these keys: the service-account, federation-issuer, and federation-rule endpoints take only an `org:admin` access token, and by default so do sensitive actions in a Claude Console organization, such as inviting a member.